**Claude Tag credential presets added in 2.1.275**

The Credentials tab of an access bundle in Claude Tag admin settings received new presets, according to the Claude Code 2.1.275 changelog. The additions were Amazon CloudWatch, CloudWatch Logs, Amazon SNS, Google Cloud Monitoring and Cloud Logging. Claude Tag also gained Datadog presets for the US3, AP1, AP2 and US1-FED sites. New Datadog connections are now limited to Datadog's read and query API routes.